A theater box office has a chat assistant that looks up seats by letting the model request a function. To trial `claude-opus-5-6`, the developer plans to have the model print JSON in its text and parse it by hand, fearing that function requests will not survive the move from OpenAI.

The workaround can be skipped. In responses from Anthropic's OpenAI SDK compatibility layer, where an official OpenAI SDK calls `https://api.anthropic.com/v1/`, three parts of `choices[].message` are fully supported: `role`, `content` and `tool_calls`, the model's requests to run tools. Existing OpenAI Python SDK handling reads them as before:

```python
def read_reply(response):  # result of client.chat.completions.create(...)
    message = response.choices[0].message
    return message.role, message.content, message.tool_calls
```

Two request-side cautions apply: `strict` on a tool definition is ignored, and on some models forcing a call with `tool_choice` set to `"required"` or a named function returns a 400 error. The layer is meant primarily for testing and comparison.